**Remove** is the menu item that takes a Claude plugin off your account in claude.ai or the Claude desktop app. A plugin bundles skills, MCP connectors, commands and agents into one unit. The steps are to open the plugin from your plugins list at claude.ai/customize/plugins/yours, open its menu, and select **Remove**. On Team and Enterprise plans, a plugin that your organization installed as required is always on and can't be removed.